A trademark attorney's watch service has flagged a lookalike mark, and he wants to open a file for his client. He does not yet know who is behind the mark, and he wonders what he will need to have ready.

Running `/ip-legal:matter-workspace new <slug>` in the ip-legal plugin of Anthropic's claude-for-legal repository starts an intake interview with seven items:

1. Client
2. Counterparty
3. Matter type
4. Confidentiality level
5. Key facts, in 2–5 sentences
6. Matter-specific overrides to the practice posture
7. Related matters, given by their slugs (short names)

The unknown party is no obstacle. The counterparty may be multiple parties or, for watch-triggered matters like his, an "unknown third-party infringer". An override records a deviation for this matter, such as "client wants aggressive posture for this mark only". The answers go into the matter's `matter.md`.